**Fetching Claude file metadata through a Foundry resource**

To look up a Claude file's metadata through a Foundry resource, three values are filled in: the resource name in `$ANTHROPIC_FOUNDRY_RESOURCE`, the file's ID in `$FILE_ID`, and the key in `$ANTHROPIC_FOUNDRY_API_KEY`. The key is sent under the header name `api-key`:

```bash
curl https://$ANTHROPIC_FOUNDRY_RESOURCE.services.ai.azure.com/anthropic/v1/files/$FILE_ID \
    -H 'anthropic-version: 2026-10-21' \
    -H "api-key: $ANTHROPIC_FOUNDRY_API_KEY"
```

This command is the Microsoft Foundry version of Get File Metadata, one of Claude's beta files endpoints.